Keeping a privacy policy in step with actual practice is the purpose of `/privacy-legal:policy-monitor` in Claude for Legal. Comparing a regulation, as a diff, with the policy and practice currently in place is the purpose of `/privacy-legal:reg-gap-analysis`. Anthropic includes both commands in its privacy-legal plugin, where the results serve as aids to the reviewing attorney's own analysis and do not state Anthropic's view of the law.